**API errors and rate limits on Claude Models on Google Cloud (Anthropic managed): whose ticket queue?**

Open the ticket with Anthropic Support: https://support.claude.com/en/articles/9015913-how-to-get-support. On Claude Models on Google Cloud (Anthropic managed), the Claude API is run by Anthropic even though you call it through a Google Cloud project. Anthropic Support handles Claude itself, and that scope includes models, API errors, and rate limits.

For an API error, note that successful responses from this offering carry a `request-id` header. If your problem turns out to concern your Google Cloud account, access, or billing, the right contact is Google Cloud Support at https://cloud.google.com/support.